**Context editing and compaction beside the memory tool**

Context editing removes specific tool results from a conversation, and it does so on the client. Compaction works differently: once a conversation approaches the context window limit, the server automatically summarizes the conversation as a whole. Either feature can be paired with Claude's memory tool, which keeps files under `/memories` that persist between sessions. The pairing with context editing serves to manage long-running conversations, and the pairing with compaction adds server-side summarization of older context.